In a Python service that writes quiz questions for a trivia app, the developer wants each call to Claude tagged with identifiers that support staff can look up. That means reading the HTTP response headers as well as the message.

With the `AnthropicAWS` client for Claude Platform on AWS (in beta), calling through `with_raw_response` exposes the headers:

```python
from anthropic import AnthropicAWS

client = AnthropicAWS()

response = client.messages.with_raw_response.create(
    model="claude-opus-5-6",
    max_tokens=1024,
    messages=[{"role": "user", "content": "Write a trivia question about volcanoes."}],
)

aws_id = response.headers.get("x-amzn-requestid")
anthropic_id = response.headers.get("request-id")

message = response.parse()
print(aws_id, anthropic_id, message.content)
```

Here `aws_id` holds the primary AWS request ID, which AWS CloudTrail indexes and which AWS support uses. `anthropic_id` holds the secondary ID for Anthropic support. Calling `response.parse()` then yields the message itself, so one call to Claude Opus 5.6 supplies the quiz question and both identifiers.